**Questions about granting secret manager access to self-hosted Managed Agents**

A self-hosted Claude Managed Agents server with a `secret_store` setting writes the secrets of vault credentials to an external secret manager, under a name prefix reserved for it. These answers cover the permissions that it needs.

*How many identities does the server use?*
One, and its access should stop at the prefix. The release archive's `iam/` directory has a file for each supported manager.

*What is done with the AWS and HashiCorp Vault files?*
Both follow one routine: replace the placeholders, then attach the policy to the identity that the server runs as. The files are `aws-secrets-manager-policy.json` and `hashicorp-vault-policy.hcl`.

*How does Google Cloud differ?*
The comments inside `gcp-secret-manager-role.yaml` contain commands, and you run them. The matching settings use the project's ID, never its number:

```yaml
secret_store:
  type: gcp_secret_manager
  project: my-project
  prefix: cma-server-prod--
```

*Can Azure access be limited to the prefix?*
No. Azure roles span a whole key vault, so the deployment needs a key vault to itself, with Azure role-based access control. Replace `SUBSCRIPTION_ID` in `azure-key-vault-role.json`, build a custom role from it, and assign the role on that key vault to the server's identity.

*Where does the check of the grant run?*
Run `validate-store` where the server runs, with its environment. On a host:

```bash
./cma-server validate-store -config /etc/cma-server/config.yaml
```

With Docker Compose, in the server's container (use `linux_arm64` on Arm):

```bash
docker compose exec cma-server /opt/cma-server/bin/linux_amd64/cma-server validate-store -config /etc/cma-server/config.yaml
```

On Kubernetes, the same command runs as a Job under the server's service account.